**Worked Example: Investigating Missed SSH Attacks with the CrowdSec Skill for Claude**

Suppose an administrator runs CrowdSec on a server and notices that SSH brute-force attempts are producing no alerts. The CrowdSec skill from the Claude marketplace accepts requests in natural language, and one of its published example prompts fits this case exactly: "Why isn't CrowdSec detecting SSH brute-force attacks?"

**Establishing context.** By its listing's account, the skill detects the environment on its own, checks that the running CrowdSec version is up to date and from the official repository, and sends the request to the appropriate operational workflow.

**Diagnosing.** Troubleshooting in the skill covers three classes of problem, each handled with structured diagnostic steps: parsing failures, missing alerts and blocking issues. An undetected SSH attack falls under missing alerts. To see how the installation is doing overall, the administrator can also use another example prompt, "Check CrowdSec health and show me current metrics".

**Making changes.** During the investigation, the administrator might ask to clear every existing decision or to alter the firewall. The listing names both actions, purging all decisions and mutating firewall state, as destructive operations, and says that the skill enforces a safety confirmation before operations of that kind.

**Other requests.** The same conversational style applies to setup work, with examples including "Install CrowdSec and set up the nginx bouncer", "Enroll my Kubernetes cluster in the CrowdSec Console", "Enable the WAF/AppSec component for my web app" and "Migrate my fail2ban setup to CrowdSec".